Finding the role-based access control (RBAC) roles for one of an organization's connectors means calling GET /v1/organizations/connectors/{connector_id}/rbac_roles with that connector's ID. The response comes back as a page whose items are `anthropic.BetaConnectorRBACRole` values. In the Anthropic Go SDK, this beta lookup is nested under the connectors resource and is named `Connectors.RBACRoles.List`:

```go
client.Beta.Organization.Connectors.RBACRoles.List(ctx context.Context, connectorID string, params anthropic.BetaOrganizationConnectorRBACRoleListParams) (*pagination.PageCursor[anthropic.BetaConnectorRBACRole], error)
```